**Q: Terraform for Claude Managed Agents on Amazon Bedrock: is that `platform = "aws"`?**

No, Bedrock has its own value. In the `anthropics/anthropic` provider (beta), `platform = "aws"` is for Claude Platform on AWS. For Claude Managed Agents on Amazon Bedrock, set `platform = "bedrock"` along with your region and AWS account ID:

```hcl
variable "aws_region" {
  type = string
}

variable "aws_account_id" {
  type = string
}

provider "anthropic" {
  platform       = "bedrock"
  aws_region     = var.aws_region
  aws_account_id = var.aws_account_id
}
```

Leave `organization_id` out of this block, even though the Claude API requires it. Your configuration is also limited in what it can declare: with this platform, use only the provider's Amazon Bedrock resource types.